**Q: Claude Code jobs in GitLab feel slow and take several rounds. Tips?**

Three practices improve performance for Claude Code in GitLab CI/CD, which is in beta:

1. Keep `CLAUDE.md` focused and concise. This is the file at the repository root that holds your coding standards and project rules, and Claude Code reads it during runs.
2. Write clear issue and merge request (MR) descriptions. The job collects context from the thread and repository, and clear descriptions reduce iterations.
3. Cache npm and package installs in your runners where possible.

Since you mention several rounds, begin with the descriptions, because that practice is the one aimed at cutting iterations.